**Replaying Managed Agents events into a dashboard, I see one workflow with only a `created` event and another stuck on "running" since an interrupt. How do I read these?**

The first run hasn't started running yet; in Claude Managed Agents (beta), that is what a workflow run with no status event means. The second may actually be paused, because a run paused after an interrupt might still show as running. Apart from that exception, four events give each run's state: `workflow_run.created`, `workflow_run.status_running`, `workflow_run.status_idle` and `workflow_run.status_ended`. For progress through the run's phases, the named stages of the agent's multi-agent program, use `workflow_run.phase_started` and `workflow_run.phase_ended`. Get these by listing the session's events, since a reopened stream doesn't replay what you missed.